Section 8.3 of the NIH/FDA clinical protocol template, part of the clinical-trial-protocol skill in Anthropic's anthropics/healthcare repository, lists two study characteristics that reach beyond the usual participant risks and call for tailored adverse event text. One is risk to individuals other than research participants, such as household or intimate contacts, communities, study clinicians, pharmacists or interventionists. The other is mandatory reporting of certain events, such as suspected child abuse or substance abuse, when the study population or the study design makes that reporting mandatory.